The Message Batches API is one of five API endpoints missing from Claude Models on Google Cloud (Google managed), which Google operates within Google Cloud's Agent Platform. The other four are the Models API, the Admin API, the Compliance API, and the Usage and Cost API. Two input sources are unsupported on this offering as well: the Files API, and URL sources for images and documents. The Messages API itself is supported there.